**Citing fetched pages and capping their size**

*Two wishes for my research helper on the Messages API: answers that point back to the page Claude read, and a ceiling on how much of each page gets loaded. Possible with web fetch?*

Each wish maps to an optional parameter in the web fetch tool definition. `"citations": {"enabled": true}` turns on citations for fetched content, and `max_content_tokens` sets the maximum content length in tokens.

```json
{
  "type": "web_fetch_20250910",
  "name": "web_fetch",
  "citations": { "enabled": true },
  "max_content_tokens": 100000
}
```

Content beyond the limit is truncated. The limit is approximate and applies to text content, not to binary content such as PDFs. In Claude Managed Agents, the `web_fetch` toolset entry accepts `max_content_tokens` but not `citations`.